Before a product launch, Sofia wants a Go script to adjust how much traffic one team's Anthropic workspace may send. She passes the workspace's ID as the string argument, the code compiles, and yet that ID is in the wrong place.

The beta method for this in the Anthropic Go SDK is `client.Beta.Organization.Workspaces.RateLimits.Update`. It calls POST /v1/organizations/workspaces/{workspace_id}/rate_limits/{rate_limit_id} and returns `*anthropic.BetaWorkspaceRateLimit`. Although the path contains two IDs, the method has one positional string argument, and it is the rate limit ID, not the workspace ID. An `anthropic.BetaOrganizationWorkspaceRateLimitUpdateParams` value follows it. The sibling method `RateLimits.List` does take the workspace ID in that position, which makes the two easy to mix up.

```go
// params is an anthropic.BetaOrganizationWorkspaceRateLimitUpdateParams
limit, err := client.Beta.Organization.Workspaces.RateLimits.Update(ctx, rateLimitID, params)
```